**Q: Retrieval scores are nice, but what I really want to know is whether users end up with right answers. What does the Claude Cookbook RAG guide use for that?**

End-to-End Accuracy answers that question. The Claude Cookbook's retrieval augmented generation (RAG) guide defines it as the number of correct answers divided by the total number of questions. On the guide's 100-question evaluation set, 81 correct answers would give 81%.

Precision, Recall, F1 Score and Mean Reciprocal Rank are retrieval metrics that assess the chunks fetched from the knowledge base. End-to-End Accuracy evaluates the entire pipeline, from retrieval to answer generation. The guide warns that its evaluations can take a while and may hit rate limits depending on your usage tier, and it suggests skipping the full end-to-end evaluation if you want to conserve tokens.